A run directory is written each time the fraud-detection skill in Anthropic's Claude for Healthcare plugin runs:

```
~/.claude/data/healthcare/fraud-detection/out/run-<timestamp>/
```

It holds `index.html`, a ranked, sortable dashboard that lists every flagged provider with exposure dollars, scheme mix, finding count and top adjudication outcomes, and that links into the referral packets. The directory also contains three stage snapshots, `referrals.json`, `adjudicated.json` and `synthesized.json`, which together form a full audit trail.